`REVIEW.md` and `CLAUDE.md` are guidance files that you add to a repository to change what Code Review flags. Code Review is the Team and Enterprise feature in which Claude reviews GitHub pull requests. Its default focus is correctness, meaning bugs that would break production, and these two files are the way to tune that focus.